# Glossary of token refresh terms in Linked billing

These terms apply to Linked billing in Claude Platform OAuth, a Beta Service whose endpoints and behavior can change. In Linked billing, a linked customer's own OAuth access token can bill only that customer.

**Connection.** The record that ties a customer's Claude organization to one of your user profiles.

**Deprecated scope.** A customer whose approval covered only this scope has no access token of their own.

**Replaced token.** A refresh token that `auth.claude.com` has already exchanged. Every refresh replaces the refresh token that you sent.

**30-second window.** The period after a replacement in which the old token can arrive again without ending the connection. A replaced token that arrives later gets `invalid_grant`, and all of the customer's tokens are revoked. Nothing can bill the customer until they link again.

**Unlinked.** The status that a customer shows once a late resend has ended their connection.

**`503` refusal.** A `503` response to a refresh that carries two marks: a `retry-after` header, and `"type": "error"` at the top level of the body. It revoked nothing, so you can send the token again after waiting at least as long as `retry-after` says. With either mark missing, the response counts as an ordinary `5xx`. A `429` calls for the same wait, or for a backoff if it has no `retry-after` header.

**Hold.** A flag in Anthropic's full refresh sample, stored as `on_hold` in Python, `onHold` in TypeScript, Java and PHP, and `OnHold` in C# and Go. The sample sets it before the refresh token leaves the process, so that a crash can't cause a second send.

**`RefreshOnHoldError`.** What the sample's `refresh_connection()` fails with when a refresh token must not be sent again, and on every later call for that customer. C#, Java and PHP name it `RefreshOnHoldException`.